Did the page of your research preview MCP tunnel in claude.ai show a banner before an Owner archived it over a leak? If it showed none, notifying your Anthropic account team involves one more request. The archived tunnel is gone for good, and a Claude Enterprise organization can't set up a new one without a particular kind of access. So when you report the leak, also ask the account team for access to MCP tunnels.